An advisor thread in Claude Managed Agents (beta header `managed-agents-2026-04-01`) is the short-lived platform thread that runs one consultation between the working model and its advisor, a more capable model. Every consultation gets a fresh thread, and each thread has its own token usage, so a developer can see when the consultation happened and price it exactly. The thread terminates itself once it delivers the advice. The consulting thread keeps its `running` status throughout.